**Memory notes vanished after merging projects**

If an imported project's memory notes seem to disappear after you combine it with a same-name project in Claude Desktop on third-party (3P), they may still be on your computer, hidden from the app. Your administrator is the person to ask for a restore. This happens when the merge couldn't copy the notes, either because the disk was almost full or because Claude Desktop was older than version 6.6395.0 at the time you chose **Merge into existing**.